Getting the best results from a conversational website request means describing goals and intent rather than technical specifics, according to the Claude plugin marketplace listing for one AI website builder. Its stated reason is that the builder excels when it has creative freedom. Supplying code examples or reference materials is still allowed, as is naming firm constraints like colors or layout preferences when the user has any. This guidance applies to the Flint plugin.